**A slash command that opens a keyboard-ready pane and leaves the transcript clean**

Suppose typing `/hello-tabs` in Claude Code should bring up a pane that takes key presses, closes on Esc, and adds no output to the transcript. In a mod's JavaScript (a mod is a plugin with hook code), each behavior maps to one piece. Keyboard control comes from `focus: true`, Esc handling comes from `closeOnEscape: true`, and silence comes from returning `{}` from the `command.run` hook. The first two are options of `$.ui.open`:

```javascript
await $.ui.open({ id: 'hello-tabs', title: 'Hello tabs', focus: true, closeOnEscape: true })
```